Lukas builds automated tutorial videos with a Claude agent that assembles them using FFmpeg. His recurring symptom is mistimed speech, with a voice line landing in the wrong part of the clip. His workaround is to scrub through each video with headphones on.

Claude can check dialogue placement itself if the system prompt tells it how. The approach is to have Claude use the bash tool to run whisper.cpp and produce caption files with timestamps. Those timestamps show when each line is spoken, giving Claude something concrete to inspect. Lukas could add this instruction to his system prompt:

```text
Use the bash tool to run whisper.cpp and generate caption files
with timestamps to verify dialogue placement.
```

This is environment inspection, in which Claude observes the results of its own actions instead of assuming the audio ended up where it was intended.